Bytes held in a `Uint8Array` or `Buffer`, or data read from disk with `fs.createReadStream()`, can be prepared for upload to the Claude API with one awaited helper call in the Anthropic TypeScript SDK. The result goes into the `file` parameter of `client.files.upload()`, with a content type chosen along the way. That helper is `toFile`, a named export of `@anthropic-ai/sdk`. With a stream, `undefined` can be passed as its second argument.

```typescript
import fs from "node:fs";
import Anthropic, { toFile } from "@anthropic-ai/sdk";

const client = new Anthropic();

await client.files.upload({
  file: await toFile(fs.createReadStream("/path/to/file"), undefined, {
    type: "application/json"
  })
});
await client.files.upload({
  file: await toFile(new Uint8Array([0, 1, 2]), "file", { type: "text/plain" })
});
```